Domain verification and domain claiming are separate steps in Claude Enterprise. Verifying a domain proves that the organization owns it. Claiming routes everyone who signs in with an address on that domain into the organization, so every future sign-up on the domain lands inside the organization's controls. A domain must be verified before claiming is turned on, and claiming cannot be reversed.